**Q: Is Claude Ultra unlimited? A friend told me the top individual plan has no caps at all.**

Your friend is mistaken: Claude Ultra has usage limits. The plan includes 10 times the Pro plan's usage every week, which is a large allowance but a finite one. Two weekly limits apply. The first is a weekly usage limit that covers all models. The second is a separate weekly limit for Fable. The confusion may come from the five-hour limit, which verified Ultra accounts don't have, but those accounts still work within their weekly limits. Anthropic may also apply additional limits at its discretion to manage capacity and ensure fair access.